# Common mistakes when Claude Code self-hosted runners run under the egress rule

The runner egress rule restricts what self-hosted runners can reach outside the self-hosted Agent Proxy. Three mistakes are worth avoiding.

**Opening DNS to cure a lookup failure.** A runner that exits with `RegisterRunner failed: getaddrinfo EAI_AGAIN api.anthropic.com` is registering directly with Anthropic instead of through the proxy. DNS should stay closed and `HTTPS_PROXY` should stay unset. Verify that the runner receives the proxy's address, then search for an older `claude`, including one launched by a wrapper script. Update every copy of the proxy before the runner's Claude Code. Finish by looking for settings that cause direct registration.

**Using the wrong opt-out when the runner can't use the proxy.** If the runner itself can't reach the proxy or doesn't trust its listener certificate, the setting to use is `SELF_HOSTED_RUNNER_SKIP_AGENT_PROXY_CHECK=1` on the runner. It takes the place of `--no-agent-proxy-session-tokens` or `SELF_HOSTED_RUNNER_NO_AGENT_PROXY_SESSION_TOKENS`, and direct API access must be reopened first. Without it, each session fails the runner's proxy check. With it, the runner registers directly, and the runner and its sessions hold tokens that also work without the proxy.

**Treating an opened host as private to a hook.** SSH clones, the network calls of lifecycle hooks, and pushes that the runner makes with your own git credentials skip the proxy. The egress rule blocks them because they run as the runner's user. Any host opened for them becomes reachable by sessions as well. Git fetches from Anthropic-managed git at the Anthropic API are different, as they can go through the proxy unless the runner registers directly.